**Q: I've been contributing to MCP for a while. Where are the actual rules for getting nominated as a maintainer: sponsors, how long review takes, that sort of thing?**

Look at the Advancement Process in the Contributor Ladder of the Model Context Protocol (MCP). The Contributor Ladder is the project's canonical definition of each role, and its Advancement Process defines four things for each one:

- the nomination process
- the sponsorship requirements
- the review timeline
- the inactivity criteria

These are defined per role, so check the one you are aiming for. The general principle behind them is that membership in MCP maintainer groups goes to individuals on merit, after demonstrated expertise and alignment with MCP's direction.